Priya is chasing a bug in a checkout form and sends Claude Code a dozen small questions in a row: change this line, rerun, look at the error, try again. Each wait breaks her concentration, and she would happily pay more to shorten it.

Fast mode in Claude Code fits this kind of work. It is a high-speed configuration for supported Opus and Fable models that makes the model up to 2.5x faster, in exchange for a higher cost per token. It is meant for interactive work such as rapid iteration or live debugging, where a person sits waiting for each reply.

Priya toggles it on with:

```
/fast
```

Once the bug is fixed and she moves to a task where nobody is waiting on the answer, cost matters more than latency, so she runs `/fast` again to toggle fast mode off.